`tool_addition` by value, part of the Claude API's `inline-tools-2026-09-15` beta, is a block in an appended `role: "system"` message that carries a full tool definition. It handles two cases: a brand-new tool, and a tool with an existing name whose description or schema has changed. When the definition differs from the current one, it replaces the tool from that message on. When the definition is identical, nothing changes, which makes the block safe to resend on a retry.